**Does Privacy Legal's DPA review only work from the controller side?**

It covers both sides. In the Privacy Legal plugin on the Claude marketplace, the `dpa-review` component reviews a Data Processing Agreement (DPA) against your own DPA playbook. According to the listing, it auto-detects whether you are the processor or the controller and then applies the matching half of the playbook. A processor's review therefore uses the processor half, and a controller's review uses the controller half. The component is meant for requests such as "review this DPA".